After two years of processing human samples, a bioinformatician receives his first mouse dataset. He plans to reuse his old settings and asks whether anything about the gene names will differ.

One thing does. The single-cell-rna-qc skill in Anthropic's bio-research plugin advises checking gene annotations during single-cell RNA-seq quality control, because mitochondrial gene prefixes vary by species: `mt-` for mouse and `MT-` for human. Mitochondrial content is one of the metrics the workflow calculates and filters on.

The complete pipeline, `scripts/qc_analysis.py`, accepts `--mt-pattern`, `--ribo-pattern` and `--hb-pattern`, which set gene name patterns for different species, and `--help` shows their current defaults. In a custom workflow the patterns are arguments to a function in `scripts/qc_core.py`:

```python
calculate_qc_metrics(adata, mt_pattern, ribo_pattern, hb_pattern, inplace=True)
```